**Do I have to watch each subagent's thread to catch approvals in a multiagent session?**

*We're on Claude Managed Agents. I worry that a subagent will wait on a confirmation that my client, which follows the primary thread, never sees.*

Your client will see it. In a multiagent session on Claude Managed Agents (beta), the server cross-posts a subagent's blocking events to the primary thread. Blocking events are the tool calls that can pause work: custom tool calls, and calls that need your confirmation under a permission policy.

Answering follows the usual pattern. Send `user.tool_confirmation` when a call's `evaluated_permission` is `ask`, and for a custom tool call that is allowed, run the tool and send `user.custom_tool_result`.